Extra care in cross-matter settings is prompted by marking a matter as heightened, one of three confidentiality levels alongside standard and clean-team. A matter is also classed by type, as a vendor AI review, a regulatory change, a policy project, an AIA (AI impact assessment), a use case (internal) or other. Both choices are made during the intake interview of the matter-workspace skill in Anthropic's ai-governance-legal plugin, from the claude-for-legal GitHub repository.